**Environment variables and the setup script in Claude Code cloud environments**

Environment variables defined on a Claude Code cloud environment aren't available to its setup script. The script runs first, before the session sets those variables. Any value the script needs must therefore be set in the script itself. When that value is an API key or token, first check whether you can use a network secret, which the environment can also store.